**How to set up an admin profile in the `ant` CLI without leaving it active**

This procedure creates a privileged profile, a named set of stored credentials, for the Claude API's organization-administration endpoints. The `--admin` flag needs `ant` 1.39.0 or later.

1. Note which profile is active now. The list marks it with `*`.

```sh
ant profile list
```

2. Log in on a dedicated profile. `--admin` adds the `org:admin` scope to those the login already requests, which keeps other commands working unless the profile already stores `org:admin` alone. `--base-url` prevents the login from going through a proxy or gateway set in `ANTHROPIC_BASE_URL`.

```sh
ant auth login --profile admin --admin --base-url https://api.anthropic.com
```

3. Set the base URL in the profile's config. A profile that already existed retains the base URL from its first login, so this step is needed in addition to the flag.

```sh
ant profile set base_url https://api.anthropic.com --profile admin
```

4. Switch back. Naming a profile at login makes it the active profile, so `admin` is now active. Activate the profile that was marked in step 1. If nothing was marked, or `admin` itself was, choose any other profile from that list.

```sh
ant profile activate <profile>
```

5. Only when no other profile exists, log out of everything so that the privileged profile does not remain active. This command deletes every profile and credential.

```sh
env -u ANTHROPIC_BASE_URL ant auth logout --all
```

For later work on `admin`, begin each command with `env -u ANTHROPIC_BASE_URL` whenever that variable names a proxy or gateway. The prefix removes the variable for that one command, and the privileged token never reaches the proxy.